**Q: Claude is in a private channel I'm not part of. Can I just DM it and ask it to summarize what's in there?**

That won't work. With Claude Tag, only the members of a private channel can have Claude read or act in it. From any other channel or DM, Claude behaves as if that private channel, its connected tools and its memory do not exist. A private channel's boundary applies to Claude the way it applies to people, so having Claude as a member gives outsiders no route in. Requests that involve the channel's history or its tools are made by members, in the private channel itself, and Claude's replies there are visible only to those members.